**Worked example: time-bounded questions in Carta Healthcare's Lighthouse**

Lighthouse is Carta Healthcare's platform for extracting clinical registry data from patient records with Claude. Anthropic's April 8, 2026 article on the company uses three questions to show that this work is more than a database lookup.

**1. "What was the most recent glucose before the procedure?"** Answering requires the exact procedure start time and then a lab value that precedes it. Carta Healthcare's system adds patient-specific context at runtime, so the prompt states the procedure start time and asks for the most recent glucose before that moment.

**2. Pre-procedure weight.** The requirement is to "find a weight documented before a specific procedure start time." The most recent weight in the record may have been taken two days after the operation, and that value is inadmissible.

**3. "Was aspirin prescribed at discharge?"** Here the task is to tell a medication ordered for the patient to take home from one administered during the stay.

These cases illustrate context engineering: deciding what to include, what to exclude and in what sequence. Each data point Lighthouse extracts calls for its own documents, time window and amount of context, and the article says even the best prompt underperforms on incomplete, unordered or poorly scoped information.

Hannah Glaser, Applied AI Applications Manager at Carta Healthcare, lists temporal logic relative to specific procedure dates among the things such a system must handle, along with reading clinical language in context, weighing conflicting evidence across documents and handling ambiguity. The article adds that three abstractors, the specialists trained in this work, can review one cardiac case and reach different but defensible answers when physician notes point one way and imaging studies another.